Every suggested fix was crossed off the list, and the Azure subscription behind a brewery's batch-notes assistant still wouldn't link. Its developer had been searching forums for someone with the same trouble.

Anthropic offers two places to take a linking problem in the Verification Portal that troubleshooting hasn't solved. The first is the company's Anthropic account team. The second is Anthropic support, at https://support.claude.com/en/articles/9015913-how-to-get-support. Both apply across the clouds that the portal links, so the choice is the same for an AWS account, a Google Cloud project, or an Azure subscription.

Whichever he picks, he should state the organization's name, give the account's ID, and reproduce the exact message that he got.